Amazon Bedrock `vnd.amazon.eventstream` responses get no byte-level idle watchdog from Claude Code unless you opt in. Opting in brings two protections together: the byte-level watchdog that closes a stalled stream, and the first-byte deadline, a limit on how long a Bedrock streaming request waits for its first response byte. The switch for both is `CLAUDE_ENABLE_BYTE_WATCHDOG_BEDROCK`, set to `1`. How long the watchdog waits is adjusted through `CLAUDE_STREAM_IDLE_TIMEOUT_MS`.

```bash
export CLAUDE_ENABLE_BYTE_WATCHDOG_BEDROCK=1
claude
```